**`inline-tools-2026-09-15`: which platforms?**

Four are documented for this beta, which lets you define a tool inside a message:

- the Claude API
- Claude Platform on AWS
- Claude Models on Google Cloud (Anthropic managed)
- Microsoft Foundry

Watch the similar names. Claude Platform on AWS is listed, but Claude in Amazon Bedrock (`bedrock-mantle`) is not. Claude Models on Google Cloud (Anthropic managed) is listed, but Google Cloud Vertex AI is not.

The beta matters for preserved thinking because it offers an append-only form, one that adds to the conversation instead of editing what earlier `thinking` blocks were produced under. Where it is unavailable, measure the break and decide, or freeze the history and replay it.